**Three ingredients that let a turn pause and continue**

Before a Claude API turn can pause and be finished later, the request that opens it needs three parts. One is the user message that states the task. Another is this field in the request body:

```json
"resumption": {"type": "enabled"}
```

The last is the `anthropic-beta` header with the value `resumption-2026-10-08`. Together they begin a turn under Resumable Messages, the beta feature that spreads one assistant turn across several requests.